Letting a professional define an outcome, without dictating each step, required moving away from a design that ran separate skills in sequence. Thomson Reuters made that move by rebuilding on the Claude Agent SDK, so that planning, delegation and orchestration across tools and content sources happen in real time. Customer data stays protected and is not used for training third-party models, according to Anthropic's July 2026 article. The product in question is the legal AI platform CoCounsel Legal.